Helm maintenance commands for the Claude Enterprise MCP tunnel stack assume, unless a step says otherwise, a `values.yaml` file and the install name `mcp-tunnel`. An install named differently puts its own name in place of `mcp-tunnel` in every step and command. Argo CD and `kubectl apply` installs, Kustomize included, follow the Helm instructions wherever none exist for their tool.